**`--algorithm` and the `k=` field**

The `--algorithm` flag of the `mcp-publisher` CLI must name the same algorithm as the `k=` field of the proof record that a domain publishes. A proof record has the form `v=MCPv1; k=...; p=...`, where `k=` declares the algorithm and `p=` holds the public key. The rule covers both DNS and HTTP authentication to the official MCP Registry, which is in preview. A record with `k=ed25519` pairs with `ed25519`, the flag's default, and a record with `k=ecdsap384` pairs with `ecdsap384`. A mismatched pair fails verification.